**`mcpdo events/list`**

`events/list` is the `mcpdo` command that lists the event types an MCP server offers, gathering every page of results.

```bash
mcpdo @my-server events/list
```

Any type that was left out because its `x-mcp-header` annotation is invalid is reported under `excluded`. `mcpdo` is the MCP Inspector's experimental connection client, and the command needs a modern connection (2026-07-28 protocol or later) to a server that advertises the Events extension, `io.modelcontextprotocol/events`. Otherwise it fails with `events_unsupported`.